**One of my memory stores vanished from the list after I archived it. Did archiving delete it?**

It wasn't deleted; it's filtered out. Listing memory stores in Claude Managed Agents (memory stores are in beta) returns the stores in your workspace, and archived ones are excluded unless you ask for them. Set `include_archived` to `true` to bring them back into the results. In Python:

```python
for memory_store in client.beta.memory_stores.list(include_archived=True):
    print(memory_store.id, memory_store.name, memory_store.archived_at)
```

Each returned store exposes `id`, `name`, and `archived_at`. The option's spelling depends on the SDK language: Java and PHP use `includeArchived`, while C# and Go use `IncludeArchived`.